# Four Ways to Answer a Demand Letter in `/demand-received`

The `/demand-received` skill, part of the litigation-legal plugin in Anthropic's claude-for-legal repository, triages demand letters that arrive at an in-house legal team. It instructs Claude to lay out 3-4 response options with their tradeoffs, then recommend one and be specific about why. Four options are defined, labeled A to D.

| Option | When it fits | Tradeoff | Next step |
|---|---|---|---|
| A, substantive response | The demand has merit or is at least debatable, and a reasoned reply protects the record. | The company is committed to a position in writing. | Run `/demand-intake` with pre-populated fields for a counter-response letter. |
| B, holding letter | Counsel needs time to investigate and does not want to concede anything or trigger the sender's deadline math. | Nothing is resolved; the letter buys 2-4 weeks. | Draft a short acknowledgment. |
| C, settlement response | Early resolution is cheaper than litigation, and the company will discuss without admitting. | The applicable rule (FRE 408 or the state equivalent) must be researched, the substance and not just the label must qualify as a compromise discussion, and claims must not be waived. | Run `/demand-intake` with `type: settlement-response`. |
| D, ignore + preserve | The demand is frivolous, or its deadline creates no legal prejudice. | Silence can be used against the recipient in some contexts, such as account stated, and a legal hold is still required. | Issue a hold with `/legal-hold --issue` if none exists, log the demand and move on. |

Options A and C both route to `/demand-intake`, A for a counter-response letter and C under the settlement type. Option B leads only to a brief acknowledgment, and Option D leads to a legal hold and a log entry.